Time savings from the elapsed-time sentence and clock on Claude Opus 5.5 are reported by Anthropic as ratios between configurations, not in minutes. The tools that an agent calls set part of its time, and a Claude API customer's tools will run at a different speed. The runs also passed tool use through an Anthropic-internal safety check that customer requests don't have. It adds time to each request and probably makes the savings on the DRACO research benchmark look slightly larger.